An engineer at a freight tracking startup notices that the requests Anthropic sends to her server all seem to open their encrypted connection the same way. She records that TLS fingerprint as a JA4 value and writes a gateway rule that admits only matching traffic.

The rule is fragile. Requests that Anthropic sends to your systems, such as tool calls to an MCP server, shouldn't be identified by their TLS fingerprint, whether JA3 or JA4. A software update on Anthropic's side can change the fingerprint at any time, and her gateway would then stop matching the requests.

Anthropic's fixed outbound IP addresses, `160.79.104.0/21` and `153.61.208.0/20`, don't change without notice, so they suit a firewall rule better. All Anthropic customers share them, which means they show only that a request came through Anthropic and shouldn't be her sole access control.